**Checklist for protecting a payment step?**

*Short version, please. Async tools on Claude Platform, and one of my tools moves money. What must my app do?*

Your application has two jobs:

1. **Refuse until your records show a pass.** Reject the payment call until your own records say the approval or check succeeded. The approver or checking system fills those records.
2. **Take the values from your records.** Have the tool accept an ID and look up the payee, address or URL, or check the value against a list you keep. Don't use such a value straight from Claude's call.

Both matter because async results can appear long after their calls. Claude keeps working in that gap, and it sometimes accepts fake text as the pending result.